Devon, a client service associate, is checking a draft before a meeting and finds a quoted sentence from a platform where he expected a dollar amount. He asks why nobody worked out the number. The alts-brief skill in Anthropic's Claude for Financial Advisors plugin has a rule for platforms that answer in prose when Claude reads them inline, that is, itself, after the dispatched `source-extract` read failed or didn't come back. Claude fills a field only from a figure the platform labels as that field. When the platform doesn't hold the field, Claude quotes the platform's own words and never turns them into a figure. The inline read handles such a platform the way its dispatched read would. So the quotation Devon found shows what the platform said about a field it did not hold.